**Decision Guide: Unusual Results When Exporting Unidentified TRES Addresses**

The `tres-export-3rd-party-contacts` skill of the TRES Finance plugin for Claude Code collects unnamed external addresses from a TRES environment and writes them to an XLSX workbook. It gives Claude a rule for each of four edge cases.

**Did the query return nothing?**
Tell the user. An empty result set likely means that every counterparty address is already in the TRES contacts list. The skill presents this as the probable cause and does not treat it as certain.

**Does one address show up in several casings?**
EVM addresses (those starting with `0x`, 42 hexadecimal-format characters long) can appear in different checksummed, mixed-case forms. Always compare them in lowercase when removing duplicates, and preserve the original case in the output.

**Is the zero address among the results?**
Include it. When `0x0000000000000000000000000000000000000000` appears, it stays in the workbook, since the user may still want to give it a label such as "Burn Address".

**Does the address fit none of the known network patterns?**
The skill infers each network from the address format. When no pattern matches, set Network to "Unknown" and keep the row. The address remains a valid counterparty, so skipping it is ruled out.

| Situation | Action | Reason |
|---|---|---|
| Empty result | Inform the user | Counterparties are likely already contacts |
| Mixed case | Lowercase to compare, original case to write | Checksummed forms vary |
| Zero address | Keep | User may label it |
| No pattern match | Keep, Network "Unknown" | Still a counterparty |